**Q: I assume fakechat keeps my conversation, so I can reload the page later and search back through it like a normal chat app?**

It doesn't. The README for the fakechat Claude Code plugin has a heading that reads "Not a real channel", and it says: "There's no history, no search, no access.json, no skill." The plugin works in a single browser tab that starts fresh on every reload, so reloading does not bring earlier messages back, and there is no search to find them with.

The README sums it up this way: "This is a dev tool, not a messaging bridge." fakechat is meant for testing the channel contract without an external service, by typing messages to a Claude Code session in a browser and seeing replies come back.